**Q: Dynamic workflows in Claude Managed Agents: opt-in or opt-out?**

Opt-out. On an agent whose `multiagent` block has type `multiagent_20261001` (beta, not accepted on Amazon Bedrock), dynamic workflows are on unless you set `workflows` to `{"type": "disabled"}`. A workflow run handles jobs with many pieces, such as reviewing hundreds of documents.

To keep them, write the choice explicitly inside `multiagent` and tell the agent in its `system` prompt when a run is appropriate:

```python
system="For a change across many files, start a workflow run that reviews them in parallel.",
multiagent={"type": "multiagent_20261001", "workflows": {"type": "enabled"}},
```

That Python fragment goes into `client.beta.agents.create()`. Disable workflows when you don't want them or when the agent's cost has to stay down.